The `origin` field of a `source_card` (the block holding a source excerpt) has a special form in Anthropic's `k12-lesson-plan-creation` skill when a social studies excerpt paraphrases or composites period language instead of quoting one document verbatim. Claude is told to set it to:

```
"adapted from <publication>, <year>"
```

This keeps the card honest about provenance. Such an excerpt cites the collection, not a page number. Page-precise citations like "p. 254" belong only on text quoted verbatim from that page, and every quotation is attributed to the document it actually comes from.